To justify why a trial should be run at all, a draft protocol moves from the clinical problem to the gap in evidence, then to the reasons the timing is right, and last to the study's impact. Claude covers that sequence in 2-4 paragraphs. This is the structure that Anthropic's clinical-trial-protocol skill, found in the healthcare plugin of the anthropics/healthcare GitHub repository, prescribes for Section 2.1, Study Rationale.